Clients of a web service may want to know the outcome of a call, a message about it, any problems found, and which request the reply belongs to. A schema for Claude's structured outputs (responses that follow a JSON schema sent with the request) can give each of those its own field. The outcome is the string `status`, the message sits in the nested `data` object, problems go in the optional `errors` list, and the request ID sits in `metadata`. The Python model that gathers all four is `APIResponse`.

```python
from pydantic import BaseModel


class Metadata(BaseModel):
    request_id: str


class APIError(BaseModel):
    code: str
    detail: str


class Payload(BaseModel):
    message: str


class APIResponse(BaseModel):
    status: str
    data: Payload
    errors: list[APIError] | None = None
    metadata: Metadata
```